A simple rule in Anthropic's hookify plugin watches a single pattern. Its YAML frontmatter has the fields `name`, `enabled`, `event`, `pattern` and `action`, and the markdown after the frontmatter is the message to display. The hookify README's example is stored as `.claude/hookify.dangerous-rm.local.md`:

```markdown
---
name: block-dangerous-rm
enabled: true
event: bash
pattern: rm\s+-rf
action: block
---

⚠️ **Dangerous rm command detected!**

This command could delete important files. Please:
- Verify the path is correct
- Consider using a safer approach
- Make sure you have backups
```